**Decision guide: which Anthropic-defined tool, and who runs it (Go SDK)**

Two questions shape a Go integration with the Claude API's Anthropic-defined tools: where the tool executes, and which client namespace accepts it.

A server-executed tool runs on the server side, and your program reads its output. A client-executed tool produces a `tool_use` block that your own code handles locally. Web search and code execution are server-executed. Bash and the text editor are client-executed, so choosing either one commits you to writing the handler.

| Need | Anthropic Go SDK struct | Note |
|---|---|---|
| Search the web | `WebSearchTool20260318Param` | Server-executed |
| Run code on the server | `CodeExecutionTool20260521Param` | Non-beta, on `client.Messages.New` |
| Run shell commands yourself | `ToolBash20250124Param` | Client-executed |
| Edit files yourself | `ToolTextEditor20250728Param` | Client-executed |
| Fetch web content | `WebFetchTool20260318Param` | `UseCache: anthropic.Bool(false)` bypasses the cache |
| Use the memory tool | `MemoryTool20250818Param` | Anthropic-defined |
| Use the advisor tool | `BetaAdvisorTool20260301Param` | Beta, on `client.Beta.Messages.New` |

If you pick `CodeExecutionTool20260521Param`, plan to read a `BashCodeExecutionToolResultBlock`. Its `Content` field is a union, so inspect `Content.Type` before anything else. The value `"bash_code_execution_result"` means `Stdout` and `ReturnCode` are available, and any other value signals an error described by `ErrorCode`.

If you pick the advisor tool, the call moves to the beta namespace. Its struct has the `Beta` prefix and is sent through `client.Beta.Messages.New`.

When a fetched page must not come from the cache, declare web fetch this way:

```go
fetch := anthropic.WebFetchTool20260318Param{UseCache: anthropic.Bool(false)}
```